**Glossary of end customer types in EFS onboarding**

These terms are for platforms that offer Enterprise Frontier Safeguards (EFS, in beta) on Claude Models on Google Cloud (Google managed). A platform is a company that serves Claude to its own customers, called end customers.

**User profile.** The record for one end customer in the platform's Anthropic organization. Its ID starts with `uprof_` and is sent on every request made for that customer.

**Standard end customer.** A new customer who uses the platform's product and the platform's bucket. The platform creates a profile and marks it as eligible in one call. Every type below departs from this path.

**Customer with an existing profile.** The platform marks the profile it already has as eligible and doesn't create a second one.

**Customer who buys API access.** The platform creates the profile with the access type `passthrough`. The field is `access_type`, spelled `accessType` in the Java and PHP SDKs and `AccessType` in the C# and Go SDKs.

**Customer who serves Claude onward.** When the end customer offers Claude to customers of their own, the platform follows the customer eligibility rules.

**Product without prompting.** If the people using the platform's product have no way to prompt the model, EFS has separate rules for those products, and onboarding follows them.

**Customer with their own storage.** This customer holds their own key and bucket, and the platform asks its Anthropic account team for the full steps first. Safety Cases, which appear when automated review finds possible misuse, are delivered to that customer's bucket.